**Event history** in AWS CloudTrail lets you audit access to the Amazon S3 bucket used for Enterprise Frontier Safeguards (beta) on Claude Platform on AWS. Open it in `us-east-2`, even if your bucket is in another region. Every `AssumeRole` call into the IAM roles that your setup created should come from the Anthropic AWS account that your setup file named. The Claude Console's setup files name account `804820989669`.